**Checklist before pointing the computer toolset at a machine that matters?**

Five steps apply to the beta computer toolset in the Claude Python and TypeScript SDKs on anything other than a throwaway machine:

1. Isolate the desktop in a dedicated, minimal-privilege container or VM per session.
2. Gate actions that have real effects with `confirm`, the approval callable you pass to the driver.
3. Keep terminals, run dialogs, and launchers off the desktop unless the task needs one.
4. Refuse input that the desktop shouldn't honor, using `ToolError`.
5. Treat everything on the screen as untrusted.

Only the second is applied by the SDK, and only through your callable. Your driver and your deployment are responsible for the other four. The security considerations for the computer use tool hold here too.